Promoting a lab-protocol plugin at a biotech company returns a 400 on one version and a 503 on another, and the developer needs to tell the two apart in her error handling.

Both responses can come from content scanning, the claude.ai organization setting whose result the Claude Enterprise Plugins API reports in each version's `content_scan`. While it is on, a request to serve a version with `POST /v1/organizations/plugins/{plugin_id}` returns `400 scan_failed` when the scan is `completed` with `assessment` `fail` or `unknown`, or `errored` with any `reason` except `scan_unavailable`. Such a version is withheld from members.

An `errored` scan with `reason` `scan_unavailable` is the special case. The response does not show whether the plugin is withheld. A request to serve that version checks the scan again, and the result determines the response: `503` if it is still unavailable, `400 scan_failed` if the scan could not run.